**Scanning the list for a name that isn't there**

A developer at a recipe-planning app typed `mealplan-prod` when linking the company's Google Cloud project to Anthropic. A week later, a teammate opens the linked accounts list, can't find `mealplan-prod` anywhere, and proposes starting over.

Before redoing anything, the teammate should look for digits instead. Anthropic's Verification Portal uses two different Google Cloud identifiers at two different moments. To link a project, you enter the project ID, not the project number. Once the project is linked, the portal lists it by its project number, not by the ID that was entered.

So the check is to compare the project number of `mealplan-prod` with the entries at https://portal.anthropic.com/linked-accounts. If the matching entry's page shows the status **Linked**, the link succeeded. Any other status has a fix in the Linked cloud accounts troubleshooting guide.